**Telling request spans from tool spans in a Claude tool loop**

When a Python application runs a tool loop with the Claude SDK's tool-runner helper, its OpenTelemetry trace contains two kinds of span from within the application's own process. A span of kind CLIENT marks a request sent to Claude. A span of kind INTERNAL marks a tool that the helper executed. Both come from the `anthropic` package and are known as SDK spans, as opposed to the API spans created on Anthropic's side. Their names and attributes were still beta on October 13, 2026.